**I assumed our custom plugin trust text only shows in the `/plugin` details pane, so people who type the install command never see it. Is that still the case?**

Not on Claude Code v2.1.339 or later. The text you mean comes from `pluginTrustMessage`, the managed-only string setting that adds your organization's wording to the plugin trust warning in the `/plugin` details pane. From v2.1.339, users who type `/plugin install` with `name@marketplace` or with a git address see that text as well.

Note the timing: on this typed path, the message appears after the install succeeds, so write it to make sense to someone who already has the plugin installed.